Grace has years of experience preparing construction bids and now maintains an MCP server for bid documents. Her list of ideas for canned instructions includes "write a birthday note", "summarize this" and "restructure a bid the way our best ones read". She has time to build only one.

The third idea is the right candidate for an MCP prompt, which is a pre-built instruction that a server offers its clients. Prompts should focus on tasks central to the server's purpose, which rules out the birthday note. They should also provide value that users couldn't easily get on their own, and a bare summary request is something anyone can type. A prompt that captures how Grace structures a bid represents her expertise in the domain her server covers.